**Our Claude Sonnet 5.5 agent runs with `between_tools`, and I plan to add per-message effort next sprint. Anything that will break?**

That combination returns a 400. Per-message `effort`, the beta that sets effort through `output_config` on a system message (`mid-conversation-output-config-2026-07-01`), does support Claude Sonnet 5.5, but only with thinking on, and a request using `between_tools` is rejected. Turn thinking on for the conversations where you want to vary effort.

Switching to Claude Haiku 5.5 wouldn't remove the requirement. Haiku 5.5 also accepts per-message effort only with thinking on; there, the value that triggers the 400 is `disabled`.